A front-end developer, Kofi, is sketching a side panel for approvers at his company. When someone asks for more Claude spending room, the panel should show that person's spending picture, and Kofi wants to know which data he can lay out.

The Claude API's Get Spend Limit Increase Request endpoint, `GET /v1/organizations/spend_limit_increase_requests/{spend_limit_increase_request_id}`, provides it in an object called `spend_summary`. While the request is `pending`, this summary is live for the requester at the request's period.

In the example response, `spend_summary` contains nine fields: `actor`, `amount`, `auto_raise`, `currency`, `period`, `period_to_date_spend`, `scope`, `source` and `spend_limit_id`. Of these, `actor`, `auto_raise`, `scope` and `source` are nested objects, and the remaining five are strings. Kofi notes that `actor` and `period` also appear at the top level of the response, so he labels the nested ones separately.